Before packaging the theater company's internal style guide and past donor letters for reuse in Claude, a development director asked who might end up seeing them and whether they would be used to train a model.

He was building a skill, which is a set of packaged instructions and reference files that teaches Claude how an organization does a specific task. On Claude Team and Enterprise plans, anything put in a skill is treated like anything else given to Claude. It is not used for training by default. It is visible only where the skill is shared, and to admins through routes such as the Primary Owner's organization-wide data export. The style guide and letters would therefore be visible wherever he shares the skill, and Owners decide who can share and publish skills.